In early 2025, a developer of a homework helper planned on two models: a quick one for vocabulary questions and a deliberate one for geometry proofs. She also wanted to read photos of worksheets and call a calculator tool.

Anthropic's releases of February 24, 2025 covered all three needs. Claude Sonnet 3.7 launched as one model that can produce near-instant responses or show its extended thinking step by step, so it could serve both question types. Claude Haiku 3.5 gained vision support, enabling it to analyze images such as the worksheet photos. The Claude API also received a token-efficient tool use implementation, which improves overall performance when using tools with Claude and was relevant to the calculator calls.